# A Resumable Messages turn as a state machine

Resumable Messages, in beta on the Claude API with the header `resumption-2026-10-08`, lets one assistant turn run across requests. A client that resumes by itself can be modeled with three states.

**SENDING.** A request is in flight. The first has `"resumption": {"type": "enabled"}`, and later ones add a token.

**PAUSED.** The client enters this state when the response's `stop_details.resumption` has the type `available`. It leaves for SENDING after these actions:

1. Add the response's `content` to the turn's `assistant` message at the end of `messages`. On the first pause with complete blocks, this creates the message. On later pauses, the blocks join the existing one. If the turn has no complete block so far, skip this action.
2. Include any complete `tool_use` block as it is, without a `tool_result`.
3. Set `resumption.token` to the token of this response, replacing the previous one.
4. Add the container ID if a response returned a `container`.

**STOPPED.** No `available` token came back. The client stops resuming and checks `stop_reason`.

| Data | Across PAUSED to SENDING |
|---|---|
| `model` (for example `claude-opus-5-6`) | Same |
| `max_tokens` (for example 32768) | Same in this design |
| Beta header | Same |
| `messages` | Gains blocks in one `assistant` message |
| `resumption` | `{"type": "enabled", "token": "..."}` with the newest token |

Each resuming request is the original request sent again, and only the fields that the feature allows to change may differ. PAUSED can be entered many times in one turn, while the number of `assistant` messages for that turn never exceeds one.